Teams reaching Claude through a cloud provider can pick the Claude Academy course that matches their cloud. On AWS, API implementation, tool use, RAG (retrieval-augmented generation) pipelines, agents and production-ready applications are taught in the 8-hour "Claude with Amazon Bedrock" (65 lessons, 8 quizzes). On Google Cloud's Agent Platform, setup, prompting, tool use, RAG, agents and production deployment patterns are taught in the 8.5-hour "Claude on Google Cloud" (66 lessons, 9 quizzes).